The organization plugin settings on claude.ai let an Owner add a plugin marketplace hosted on GitHub Enterprise Server (GHES), available for Team and Enterprise plans. Anthropic's backend then fetches and syncs the repository using the GitHub App from admin setup, and nothing is needed per user once it is added. A user who wants the marketplace without connecting their own GitHub Enterprise account can ask an Owner to add it there.